**Dropping `offline_access` from Vertex workforce sign-in in Claude Desktop**

*Vertex Workforce Identity with OIDC in Claude Desktop. How do I stop it requesting the `offline_access` scope?*

Set the boolean subfield `inferenceVertexWorkforceOidc.omitOfflineAccess` to `true`. It omits `offline_access` from the OIDC scope request. Claude Desktop v1.17377.1, dated 2026-06-30, was the first release with this subfield. The dotted name is the MDM form, for plist or registry deployment. Non-MDM users and bootstrap remote configuration use this JSON, where the flag is nested under `inference.credential.oidc`:

```json
{
  "inference": {
    "credential": {
      "oidc": {
        "omitOfflineAccess": true
      }
    }
  }
}
```

The JSON path has no Vertex prefix, although the MDM name does.